No second Dockerfile is needed when both MCP tunnel images in Claude Enterprise must trust a forward proxy's CA. This command builds and pushes the gateway image, and the client build swaps in `tunnel-client` and its digest:

```bash
docker build --platform linux/amd64 --build-arg IMAGE=us-docker.pkg.dev/anthropic-public-registry/images/tunnel-gateway@<gateway-digest> \
  -t registry.example.corp/tunnel-gateway:<chart-version>-1 . &&
  docker push registry.example.corp/tunnel-gateway:<chart-version>-1
```

Skip any build that you don't need. The tag must be new each time, the registry is your own, and the platform matches your nodes or host. The verified base image arrives through `--build-arg IMAGE`.